An AI platform for agricultural cooperatives has two kinds of buyers. Farmers use its crop-advice app, while a seed company pays for raw Claude API access through the platform's gateway. The developer wants a safety action against one buyer to leave the others alone.

User profiles on the Claude API do this. A user profile is Anthropic's record of one end customer, and a restriction or ban can apply to that profile instead of the whole organization. The seed company buys API access, so its profile needs `access_type="passthrough"`, which isn't the default. In the Anthropic Python SDK:

```python
client = anthropic.Anthropic()

profile = client.user_profiles.create(
    access_type="passthrough",
    external_user_details={"reference_id": "cust-8f2a1c", "country": "US"},
)

print(profile.id)
```

`profile.id` holds the new ID. `reference_id` is the platform's own identifier for the customer, and `country` is the customer's country. For a customer who only uses the app, the developer leaves `access_type` out, which creates an `application` profile.